**Before and after: building requests from a per-conversation snapshot (Python)**

A harness for the Claude API sends conversations to Claude Fable 5.1 with preserved thinking, replaying earlier `thinking` blocks, and sometimes lets a non-Claude model answer. `registry` below is the application's own tool store.

**Before**

```python
def tools_for(conversation):
    return [t for t in registry.current() if t["name"] in conversation.enabled]
```

Two things can shift between requests. If someone rewords a description in the registry, the tool no longer matches, because the prefix check (which confirms that content before a block is unchanged) compares name, description and `input_schema` together. One reworded tool invalidates all blocks minted up to then. If `enabled` gains or loses a plain tool, the same invalidation follows, reported with the pattern `tool_set_changed`.

**After**

```python
import copy

def start(conversation):
    conversation.tools = copy.deepcopy(
        [t for t in registry.current() if t["name"] in conversation.enabled]
    )

def tools_for(conversation):
    return conversation.tools

def record_outside_turn(conversation, reply_text):
    conversation.messages.append({
        "role": "assistant",
        "content": [{"type": "text", "text": reply_text}],
    })
```

The snapshot taken in `start` freezes each tool's text for the life of the conversation, which prevents both `tool_schema_changed` (an edited definition) and `tool_set_changed`. When availability has to change later, add or withdraw tools by reference and leave the snapshot alone.

`record_outside_turn` handles the non-Claude reply. It appends an ordinary assistant message at the end and touches nothing before it. Such a message may hold `text` and `tool_use` content but no `thinking` blocks. Under those conditions the thinking already in the history stays valid, and blocks that Claude Fable 5.1 mints after the outside turn are valid too.